**Why does the deploy-rollout triage file in Anthropic's On-Call Kit contain a long story about a webhook?**

That story is a worked investigation, written in journal style, inside `skills/triage/references/deploy-rollout.md` in the GitHub repository anthropics/oncall-kit. It follows a fictional incident, INC-142, titled "deploy-status webhook went dark," in which the channel that announces deploys fell silent while deploys kept landing. The file explains that it keeps the narrative because "the *shape* of the investigation recurs even when the specifics don't." A reader sees the whole sequence: the symptom, the paper checks, a misleading test result, an evidence detour, the root cause and the verification. The incident belongs to the kit's fictional webshop-CI universe, and the file tells teams to replace that example content with their own.